# An annotated Messages API request for Claude Haiku 5.5

The body below asks Claude Haiku 5.5 to plan a meeting agenda. Each field is explained underneath, along with the fields that are deliberately absent.

```json
{
  "model": "claude-haiku-5-5",
  "max_tokens": 16000,
  "thinking": { "type": "adaptive" },
  "output_config": { "effort": "medium" },
  "messages": [{ "role": "user", "content": "Draft an agenda for a 30-minute sprint review." }]
}
```

**`thinking`.** The value `adaptive` stands where a Claude Haiku 4.5 request had `{ "type": "enabled", "budget_tokens": 8000 }`. The older form gets a 400 error from Claude Haiku 5.5.

**`output_config.effort`.** With no token budget to set, this field governs how much the model thinks. The example uses `medium`. If the Claude Haiku 4.5 version of a workload had no thinking, or kept its budget small to save tokens, pick a lower level: Claude Haiku 5.5 then thinks less, and on simpler requests it may not think at all.

**No `display` key.** As written, the request returns thinking blocks whose text is empty. An application that showed summarized thinking on Claude Haiku 4.5 and wants to keep doing so changes one line:

```json
"thinking": { "type": "adaptive", "display": "summarized" }
```

**No sampling parameters.** `temperature`, `top_p` and `top_k` are left out on purpose, because requests to Claude Haiku 5.5 should omit all three. Whatever they were meant to achieve is now requested in words. A team that wants a conventional, tightly structured agenda says so in the prompt.